**Require human review of every message that uses personal connectors** is a Claude Tag setting available on the Enterprise plan. Claude Tag is the Claude app that works in Slack channels, and personal connectors are members' own claude.ai connectors. With the setting on, a member reviews every result from those connectors before it posts to the channel. To enable it, go to `claude.ai/admin-settings/claude-tag`, select the **Personal connectors** tab under **Claude's access**, and turn the setting on.